A sales rep looking for displacement or integration opportunities at a prospect should check what that company buys, which is the job of the Vendors / Technology list. Co-sell angles and mutual connections come from the Partners list, positioning context comes from Competitors, and a view of go-to-market and shared target customers comes from Customers. This pairing of purpose and list is set out under Key Relationships & Ecosystem in the Sales / Business Development tear sheet, part of the S&P Global plugin's tear-sheet skill in anthropics/financial-services.